**Matching an announcement, its fragments, and the final message**

Linking the pieces of one previewed reply in Claude Managed Agents (beta) means reading a shared ID, and the Python SDK exposes it in a different place on each event. The buffered `agent.message` has it at the top level as `event.id`. A text fragment (`event_delta`) points to it through `event.event_id`. The opening `event_start` nests it, next to the previewed type:

```python
if event.type == "event_start":
    print(event.event.type, event.event.id)
```